**One model, one loop in the commerce-agents design**

Nothing routes, classifies or hands off a request in the reference shopping and merchant agents of anthropics/commerce-agents, because the conversation belongs to one model from start to finish. Each turn follows a fixed sequence: read the cached prompt, issue tool calls (the calls of any one round execute concurrently), then close with text and presentation calls. The code for this sequence sits in the `orchestrator.py` file of each runtime, as `ShoppingAgent.stream_turn` for the shopping role and `MerchantAgent.stream_turn` for the merchant role.